`tar` is a suitable tool for copying files out of a session's `/workspace` on a self-hosted Claude Managed Agents server, because it doesn't follow symbolic links. That property is the requirement: whichever tool makes the copy should leave symbolic links unfollowed. The rule holds both for copies taken from the running container or pod and for copies taken from a read-only mount of the volume.